**Checking whether a bulk job is done**

A bike rental company has Claude condense rider reviews in bulk, and its admin page should show "finished" once the job is over. The Java developer saw the constant `ENDED`, took it for an enum value, and wrote the check with `==`.

The job runs on Claude's Message Batches API, which processes Messages API requests asynchronously. In the Java SDK, `MessageBatch.processingStatus()` returns a class, not a Java enum. It must be compared with `equals`, because `==` on objects tests whether two references are identical.

```java
batch = client.messages().batches().retrieve(batch.id());
if (batch.processingStatus().equals(MessageBatch.ProcessingStatus.ENDED)) {
    System.out.println("finished");
}
```

The `retrieve` call fetches the batch's current state before the comparison. A waiting loop follows the same rule and uses `!batch.processingStatus().equals(MessageBatch.ProcessingStatus.ENDED)` as its condition.